A tutoring marketplace's developer has a replacement credential in hand and suspects that the cluster still holds the wrong one. The install is a Claude Enterprise MCP tunnel on Helm, where the setup token lives in the `tunnel-setup` Secret. Before removing a Secret that contains a mistaken credential, write down which credential it is. Then delete it and create the new one, pasting the token at the prompt:

```bash
kubectl -n mcp-tunnel delete secret tunnel-setup --ignore-not-found
(
  printf 'Setup token: '; read -rs TOKEN; echo
  [ -n "$TOKEN" ] && printf %s "$TOKEN" |
    kubectl -n mcp-tunnel create secret generic tunnel-setup \
      --from-file=setup-token=/dev/stdin
)
```

Success looks like `secret/tunnel-setup created`. An install with a different name uses that name in place of `mcp-tunnel`. Docker Compose skips this step, and research preview tunnels need release 3.0.0 or later.